**Listing every untyped field on a Claude API response**

*While debugging, I'd like to print whatever the Claude API sent back that the Anthropic Python SDK has no documented property for. Do I have to parse the raw JSON and diff it myself?*

No diffing is needed. Responses in the Anthropic Python SDK are Pydantic models, and undocumented properties end up on them as extra fields. `response.model_extra` gives you all of those extra fields together as a dict. If you already know the name of the one you want, access it as an attribute on the response.

```python
print(response.model_extra)   # dict of all extra fields
print(response.unknown_prop)  # one extra field
```

Here `response` is the object that the SDK call returned, and `unknown_prop` stands in for the real property name.